# Design note: adding a date and time tool to a Claude API chat app (Python)

**Goal.** Let users ask for the current time, using a tool: a function in our code that Claude can request through the Claude API.

**First request.** `get_current_datetime_schema` is the JSON schema describing the tool, `client` is the API client, and `model` holds the model name.

```python
messages = []
messages.append({
    "role": "user",
    "content": "What is the exact time, formatted as HH:MM:SS?"
})

response = client.messages.create(
    model=model,
    max_tokens=1000,
    messages=messages,
    tools=[get_current_datetime_schema],
)
```

**Flow.** That call is the first of five steps: the user message goes to Claude with the tool schema. Second, we receive an assistant message with a text block and a tool use block, the latter saying which tool to call and with what parameters. Third, we extract the tool information and execute the real function. Fourth, we return the tool result to Claude with the complete conversation history. Fifth, we receive the final response.

**State.** The fourth step drives the storage design. Claude keeps no conversation history from one API call to the next, so we manage the `messages` list manually. For tool responses, the stored assistant message must retain its entire content structure, with no block removed.

**Required changes.** Our history helpers, `add_user_message()` and `add_assistant_message()`, currently support single text blocks only. Helpers of that kind have to be updated once tools are in use, so both will be rewritten to handle multi-block content (messages made of several blocks), including tool use blocks.